"Data is not software" is a heading in Anthropic's June 3, 2026 article "How Anthropic enables self-service data analytics with Claude". Under it, the authors compare analytics agents with coding agents. Coding, they write, is an open-ended solution space that rewards the models' creativity, and documentation and tests act as natural guardrails against hallucination. Analytics differs: there is often only a single correct answer using a single correct source, with no deterministic way of proving that the answer is correct.